**The Config page at the organization level (Claude for Government)**

The organization-level Config page is a part of the Claude for Government admin portal meant for organization owners. An owner uses it to set product settings, and with them the product's behavior, for everyone who belongs to the organization. It is also the place where an owner can see how connectors and plugins inherited from the tenant, the level above the organization, behave within that organization.